The `incident-investigate` checklist in Anthropic's claude-tag-oncall plugin gives two rules for placing an incident in time. First, confirm that the dashboard, the alert, the deploy tool and the chat are all being read in the same timezone, because a one-hour offset manufactures false "just before" correlations. Second, distrust deploy markers: "Deployed at 14:08" may record when the rollout started, while the last pod may have flipped at 14:20. To line up an incident's onset with a deploy, the checklist says to use per-version traffic share over time instead of the marker.